**Why one Claude login can show two different sets of chats**

Someone who joins a Claude Team or Enterprise organization with the email address they already used for Claude may open the app and not find their earlier chats and projects. That work can still exist, because one email address can hold two accounts. The earlier chats belong to the personal account, the one the person signed up for on their own, while the new workspace is the organization account. Claude keeps chats and projects separate for each of the two, so what you see depends on which account is currently selected.